A theater's stage-management helper caches the prompt book and cue sheets. Its Python code builds request arguments in two nearly identical blocks, one for the first call to Claude and one for retrying a refusal on another model, and the blocks keep drifting apart.

Fallback credit, a Messages API beta that makes the retry cheaper through a token from the refusal, fits a single function in the Python SDK:

```python
client = anthropic.Anthropic()


def send(model, messages, token=None):
    return client.beta.messages.create(
        model=model,
        max_tokens=1024,
        cache_control={"type": "ephemeral"},
        messages=messages,
        fallback_credit_token=token or anthropic.omit,
        betas=["fallback-credit-2026-07-01"],
    )
```

The call goes through `client.beta.messages.create`, with the beta and a top-level `cache_control` on every request. The first request has no token, so `token or anthropic.omit` leaves the parameter out. The retry passes the value from `stop_details.fallback_credit_token`, within 5 minutes and to a permitted fallback model.